The Eulerian Marketing Platform MCP, which connects Claude to a Eulerian Technologies account, publishes a tool list on its Claude marketplace page. Among the entries are these batch reporting tools:

```
flat_aggregate_batch_reporting
dimensions_batch_reporting
kinds_batch_reporting
mcp_analytics_batch_reporting
```

The list also contains `mcp_analytics_autoreport`, `getallowedwebsite_account` and `eulerian_tool_invoke`, alongside other tools for activation and data mining.